When Claude Code's consent prompt for spending usage credits on a Fable model closes before you reach it, the turn can end with "the prompt to confirm went unanswered". If you would rather continue on a model that doesn't bill usage credits, pick one with the `/model` command. If you want to stay on Fable and only need longer to answer, assign a longer value or `"never"` to `dialogExpiry`.